A travel-planning agent has already run several searches when Claude declines to go on. Throwing that work away would mean repeating the searches, so the developer wants the next model to carry on from there.

With Resumable Messages (beta, header `resumption-2026-10-08`), a refusal whose `stop_details.resumption.type` is `available_on_other_model` supplies a token for a retry on a different model, sent within 5 minutes. The contents of `messages` determine what that model does. To have it take over the turn, end `messages` with all the complete content blocks of the turn. That includes the complete blocks of the refused response itself.

The new response opens with a `fallback` block. The agent should append this response's `content` to the same `assistant` message that holds the earlier blocks, so the turn remains one message.